An analytics engineer, Grace, wants a script to run each time Claude queries the database through her Claude Code plugin, `my-plugin`. The plugin declares an MCP server named `db`, which gives Claude tools from that external system. She set her trigger to match `db`, and it has never fired.

A hook's `matcher` must use the tool's full name, because a matcher on the server name alone never fires. Tools from an MCP server that a plugin declares are named `mcp__plugin_<plugin>_<server>__<tool>`. The `query` tool on the `db` server in `my-plugin` is therefore `mcp__plugin_my-plugin_db__query`. Grace writes that in `hooks/hooks.json`:

```json
{
  "hooks": {
    "PostToolUse": [
      {
        "matcher": "mcp__plugin_my-plugin_db__query",
        "hooks": [
          {
            "type": "command",
            "command": "\"${CLAUDE_PLUGIN_ROOT}/scripts/log.sh\""
          }
        ]
      }
    ]
  }
}
```

The same full name is the one to use in permission rules.